Fitness-app developers want Claude to unpack a zipped export of workout data, fit a trend model and plot the result. They assume they must ship their own libraries for the job. The code execution tool on the Claude API runs in a sandbox with these Python libraries pre-installed:

- Data science: pandas, numpy, scipy, scikit-learn and statsmodels.
- Visualization: matplotlib and seaborn.
- Math and computing: sympy and mpmath.
- Utilities: tqdm, python-dateutil, pytz and joblib.

The container also includes command-line tools such as unzip, unrar, 7zip, bc, rg (ripgrep), fd and sqlite.

The whole workout pipeline fits within that set: unzip opens the archive, pandas loads it, statsmodels fits the trend, and seaborn draws the plot. Checking the list in advance matters because the container has no internet access, so Claude can't install additional packages at runtime.